So that an agent can make the same tool call in evals and in production, Anthropic recommends giving it a single URL plus one credential per environment. The credential determines whether a call is routed to a frozen snapshot or to live systems. It should be stored in the company's secrets vault and fetched by the runtime at start, which keeps it out of the agent's code and config. The authenticated endpoint that does this routing, while also checking identity, authorizing each tool and logging every call, is the MCP gateway in the December 14, 2026 article "Don't let infrastructure slow down your agent build."